**What to do when: a decision guide for interactive use of Claude Code 2.1.325**

Each entry names a moment in a Claude Code 2.1.325 session and the action that fits it.

**Your organization's policy blocks a request.** Read the line under the error, which 2.1.325 added. You can run `/rewind` and change the message, or you can run `/clear`.

**A background MCP task asks a question that you can't answer yet.** MCP is the Model Context Protocol, through which Claude Code talks to external servers. Press Esc, which now means "answer later". The server receives nothing, and the question remains in `/tasks`. Claude is told when a task is waiting for your answer and can direct you to `/tasks`.

**Remote Control disconnected when you ran `/resume` or `/teleport`.** Both commands now disconnect first if the connected session has a share link, or if that can't be checked. Run `/remote-control` to connect again.

**VS Code shows a suggested next prompt.** The extension now offers prompt suggestions wherever the terminal shows them. Press Tab to accept one, or set `promptSuggestionEnabled: false` in Claude Code's settings.json to turn them off.

**You are signing in to an MCP server from the VS Code panel in an SSH, WSL or container window.** Paste the redirect URL into the field added for that purpose.

**You want to sign in to VS Code through the Console without creating an API key.** Use the Console sign-in added in this version, which creates none.